**Reviewer's checklist for a chronology built by the litigation-legal `/chronology` skill**

Outputs of Anthropic's litigation-legal plugin (GitHub repository anthropics/claude-for-legal) are drafts for attorney review. Its `/chronology` skill leaves markers in a matter timeline that show counsel where to look.

**Start with the `verify` tags.** The skill says that entries tagged this way, such as `[model knowledge — verify]`, carry higher fabrication risk than entries drawn from documents and should be checked first. The tags should all be intact, since Claude is instructed never to strip or collapse them: they are the quickest way for counsel to see what needs verifying before it is pulled into a brief or statement of facts.

**Read the Sources: line of the reviewer note.** When deadlines were computed or rules cited while no research connector was reachable, the skill has Claude record that fact there. It does not appear as a standalone banner. The reviewer note is defined in the `## Outputs` section of the plugin's CLAUDE.md configuration file.

**Find each `[SME VERIFY: privilege status]` marker.** Under the B-mixed privilege posture, chosen for mixed or unscreened documents, this marker accompanies two flags:

- `priv: flag` covers material that is confidently or likely privileged, including communications with counsel, work-product memos, privileged drafts and joint-defense material. It is also the default in doubtful cases: a close dominant-purpose call, borderline litigation contemplation or mixed content.
- `priv: review` covers documents on which no call could be made, for example unreadable ones or those lacking sender/recipient metadata.

**Correct any over-flagging.** The skill leans toward flagging on purpose. In its terms, over-flagging is a two-way door that counsel can fix in review, whereas under-flagging waives privilege and is a one-way door.